Each round of improving a Claude-powered app against a fixed eval leaves behind a reason, a diff and measurements. In the default hillclimb layout, the analyzer's account of what changed and why is `change.md`, and the diff really applied to the code is `change.patch`. The measurements are that round's `results.jsonl`, `summary.json` and `traces/<id>_rep<k>.json` transcripts. All of it is grouped in a numbered round directory under `.claude/hillclimb/<flow>/`: `v1/` for the first round, `v2/` for the second, and onward.